**Q: My chat app replays the whole history each turn, and sometimes it swaps the tool list midway. On Claude Haiku 5.5 that turn occasionally 400s. Related to thinking? I can't even see any thinking text.**

Quite possibly. Claude Haiku 5.5 launched on October 7, 2026 with adaptive thinking on by default, so a response can begin with `thinking` blocks without your asking. Their text is omitted unless you set `thinking.display` to `"summarized"`, which explains why you see none.

A request that sends those thinking blocks back after a change to `system`, `tools`, or earlier turns can return a 400 error. Replacing the tool list is a change to `tools`, so check whether the failing requests also carry earlier thinking blocks.